**Halved screenshots, doubled coordinates**

An application that halves its screenshots must double the coordinates Claude sends: a click at (300, 200) is dispatched to the browser at (600, 400). Resizing may be unavoidable with the Claude API's browser use tool (`browser_toolset_20260801`), because `screenshot` and `zoom` images that are too large get rejected, never downscaled. Two ceilings apply: the image size limits of the model in use, and a stricter per-image limit for requests containing more than 20 images. The correction applied to coordinates is the inverse of the resize factor.